A PHP application that wants structured output from Claude has two routes in the Anthropic PHP SDK, and the client decides which one applies. With `MantleClient` on Amazon Bedrock or `Foundry\Client` on Microsoft Foundry, the route through at least SDK version 1.22.0 is a raw schema, since these clients don't accept the SDK's helper classes. Those helper classes, the SDK's supported form of structured output helpers, are the `StructuredOutputModel` classes.